**I'm new to this. If I just describe an app in words, how do I get the Lovable plugin in Claude Code to make it, and does it go online right away?**

Run the Lovable plugin's `/lovable:build` command and give it your description. An example request is "build me a project tracker with a Kanban board". The command creates a new Lovable project from what you wrote and then monitors the build. Going online is a separate, optional step: `/lovable:build` can deploy the project to a public URL, but it does not have to. The plugin asks you to confirm before it spends build credits and again before it publishes to a public URL.